Anthropic's Life Sciences AI Adoption Index, a self-assessment for organizations preparing AI pilots, rates validated data and IP governance from no formal data governance for AI inputs (1–2), through data classification in progress with basic access controls (3–4), to validated data sources, clear IP ownership and audit-ready provenance (5–6). It rates AI and ML maturity from no AI experience beyond exploratory tools, through initial models in production such as predictive analytics or image analysis, to multiple AI applications deployed across the development lifecycle.